**A clean report and the directory's rules**

Priya manages a small team that makes a plugin for travel agents. An engineer tells her that he went through every item on the pre-submission list and fixed each finding, so the plugin must meet all the rules for listing. She asks whether anything else applies.

Something does. The Claude plugin pre-submission checklist covers only the automated checks that the developer portal runs: validation, started with the **Validate** button, and the scan that follows submission. Every plugin in the Claude plugin directory must also follow the Anthropic Software Directory Policy, which is published at https://support.claude.com/en/articles/13145358-anthropic-software-directory-policy.

Priya's team should use the checklist to clear the automated findings, and read the policy separately to confirm that the plugin follows it.